**Q: I'm new to Claude Managed Agents and working in Java. What's the least I have to do to get something running?**

Two calls. First create an agent, the reusable, versioned object that holds the model, system prompt and tools, with `client.beta().agents().create(...)`, passing an `AgentCreateParams`. Then start a session that points at that agent with `client.beta().sessions().create(...)`, passing a `SessionCreateParams`.

```java
var agent = client.beta().agents().create(AgentCreateParams.builder()
    .name("Coding Assistant")
    .model(BetaManagedAgentsModel.of("claude-opus-5-6"))
    .system("You are a helpful coding assistant.")
    .build());

var session = client.beta().sessions().create(SessionCreateParams.builder()
    .agent(agent.id())
    .environmentId(environment.id())
    .build());
```

Here `environment` was created earlier with `client.beta().environments().create(...)`. The order matters because a session needs an agent that already exists. Agents persist, so create yours once during setup, store its ID, and reuse it for later sessions.